Adopting `computer_toolset_20260801` for computer use on Claude Sonnet 5.6 involves more than swapping an identifier. Put the toolset where the earlier computer use tool was, and delete the beta header that the earlier tool needed. Then revise the request and the agent loop, the code that runs Claude's actions and sends back results. The loop needs the change because Claude Sonnet 5.6, working through the toolset, can issue several actions in a single turn.